**Q: I'm new to prompting Claude. When I add a sample answer to my prompt, how should I lay it out?**

Build it from three key elements. Start with a clear introduction that tells Claude what follows, such as "Here is a example input with an ideal response". Next, use XML tags for structure: `<sample_input>` wraps the input and `<ideal_output>` wraps the response you want. Finally, fill those tags with a concrete example that demonstrates the desired behavior.

For a prompt that asks Claude to classify tweets as positive or negative, the three parts fit together like this:

```
Here is a example input with an ideal response
<sample_input>
Oh yeah, I really needed a flight delay tonight! Excellent!
</sample_input>
<ideal_output>
Negative
</ideal_output>
```